While debugging an installer, a desktop app developer watches Claude Code run a PowerShell command that finishes in a temporary folder outside her working directories. The next command starts back in the project folder, and she wonders whether that jump is a bug.

It is the default behavior of Claude Code's PowerShell tool. When a foreground PowerShell command in the main session ends outside the working directories, Claude Code resets to the project directory. By default the reset is tied to that condition. She would like every command to begin from the same place, so she sets this variable:

```
CLAUDE_BASH_MAINTAIN_PROJECT_WORKING_DIR=1
```

With it set, Claude Code resets to the project directory after each command. The variable has `BASH` in its name, yet it governs this PowerShell behavior.